Packages in the `servers/` directory of the anthropics/healthcare GitHub repository follow the `modelcontextprotocol/servers` convention. The convention, as the directory's README describes it, has two parts: each package is runnable via `npx` or `uvx`, and a plugin refers to it by `command` in the plugin's `.mcp.json` file. The directory is intended for customer-hosted MCP (Model Context Protocol) server source, and its README says it has no packages yet.